**When a Claude API file deletion fails with HTTP 400**

An HTTP 400 reply to an attempt to delete a file through the Claude API may carry one of four specific codes: `organization_on_hold`, `cmek_key_network_blocked`, `cmek_key_disabled` or `claude_code_key_creator_not_member`. Since all four share status 400, the status alone does not tell them apart. Error handling should also allow for the general HTTP errors, which any method can return. The four codes are the ones listed for the Delete File endpoint, `DELETE /v1/files/{file_id}`.